**Q: New to Claude Code here. In auto mode I saw a faint row saying "Not run". Did a command fail?**

The tool call behind that row never ran. The dim "Not run" row marks a call that was skipped because auto mode's check on it had no usable answer. Claude Code 2.1.296, released October 9, 2026, introduced this display; before it, the same situation showed up as a red error. So when "Not run" appears, read it as a call that didn't take place because the check was inconclusive, and not as error output from the tool itself.